The Claude API's MCP Connector covers one situation: an MCP (Model Context Protocol) server that is remote and that the API is able to reach. It differs from the `mcp` package in Anthropic's Go SDK (`github.com/anthropics/anthropic-sdk-go/v2/mcp`). That package works on an MCP session that the Go application has connected itself, and it converts the session's tools into tools for the SDK's beta tool runner.